# Web habits compared with MCP app widget equivalents

Several common web techniques fail inside an MCP app widget. The `build-mcp-app` skill, shipped in Anthropic's `mcp-server-dev` plugin, explains why: the widget's iframe is subject to an HTML `sandbox` attribute and also to a restrictive Content-Security-Policy (CSP). Nearly everything external is refused, and a widget is expected to be self-contained. The table sets each habit beside its replacement.

| Habit | Why it fails in the widget | Replacement |
|---|---|---|
| `fetch()` to your own API | Cross-origin requests are blocked | `app.callServerTool()` |
| External stylesheet | `style-src` restriction | Styles inlined in a `<style>` tag |
| Loaded fonts | `font-src` restriction | System fonts, such as `font: 14px system-ui` |
| External `<img src>` | CSP `img-src` plus referrer hotlink blocking | Server-side fetch, inlined as a `data:` URL in the tool result payload |
| `window.open()` | Sandbox lacks `allow-popups` | `app.openLink({url})` |
| `<a target="_blank">` | Sandbox lacks `allow-popups` | Intercept the click, call `preventDefault()`, then `app.openLink` |

The replacements fall into three groups. Data and images move to the MCP server: `callServerTool` calls a tool on the server directly, bypassing Claude, and returns its result, while images arrive already encoded in the tool result. Styling stays inside the widget's own HTML. Navigation goes to the host, which opens the URL in a new browser tab.

```js
const result = await app.callServerTool({
  name: "fetch_order_details",
  arguments: { orderId: "1234" },
});

await app.openLink({ url: "https://example.com/cart" });
```